In Resumable Messages, a beta feature of the Claude API enabled with the `resumption-2026-10-08` header, the fallback block rules govern how an application handles a turn that a second model took over after a refusal. They apply in two situations. The first is a retry that sets `resumption.token` to the refusal's token, names another model, and ends `messages` in the turn's complete blocks. The second is a server-side fallback. In both, the rules cover repeated text, sending blocks back unchanged, the beta header, and skipped tool calls.